**Coming from Python, I keep looking for `parsed_output` on the response in Claude's C# SDK. What's the equivalent?**

C# gives you the parsed value through the content blocks. When you use structured outputs with the generic `client.Messages.Create<T>()` overload, the SDK parses each text block into your type, and calling `Parsed()` on a block retrieves the result. For a response created with `Create<ContactInfo>()`, a short LINQ chain finds the first parsed object:

```csharp
if (response.Content.Select(block => block.Parsed()).OfType<ContactInfo>().FirstOrDefault() is { } contact)
{
    Console.WriteLine(contact);
}
```

`OfType<ContactInfo>()` keeps only values of your type, and the `is { } contact` pattern runs the body only when one was found. `ContactInfo` here is the plain class or record that you passed as `T`.